**Q: I'm new to Claude Code plugins. How do I write a skill that kicks in when it's relevant, without anyone typing a command?**

You want a model-invoked skill, which is activated by the context of the task. The README for the example-plugin in Anthropic's `claude-plugins-official` repository gives this template for the YAML frontmatter at the top of the skill's `SKILL.md`:

```yaml
---
name: skill-name
description: Trigger conditions for this skill
version: 1.0.0
---
```

The template has three fields. `name` identifies the skill, `description` states the conditions that should trigger it, and `version` carries a version number such as `1.0.0`. Place the `SKILL.md` file in its own subdirectory of the plugin's `skills/` directory.